**First letters that belong in a Claude Tag API query string**

Four first letters are valid for Slack IDs in query strings of the beta Claude Tag API for Claude Enterprise organizations. `C` and `G` mark Slack's channel IDs and go in `slack_channel_id`. `T` marks a Slack workspace, meaning its team ID, while `E` marks an Enterprise Grid; both go in `slack_workspace_id`. The fragments below use illustrative values:

```
slack_channel_id=C0456WXYZ
slack_workspace_id=T0123ABCD
```

Substituting the API's own `slch_` or `slws_` identifiers fails that first-letter check with a `400`.